Ahead of a quarterly planning meeting, an operations analyst needs two things: which versions of the company's services are running where, and how much CI capacity the teams have consumed.

CircleCI describes this as day-to-day project management, and its MCP Server, a remote connector that links Claude to CircleCI pipelines, helps with both requests. Through it, Claude can check component versions across a fleet, that is, across the set of components a team deploys. Claude can also pull usage data for cost and consumption analysis. The connector's tool list contains `list_deploy_component_versions` and `download_usage_data`. The analyst can ask for the version overview and the usage figures in conversation instead of gathering them by hand from the dashboard or CLI.